A meal-delivery startup runs its menu writer and its complaint triager on the Claude API, and the finance lead keeps asking which one drives the bill. So far an engineer has been summing token counts from application logs into a spreadsheet.

Claude Platform already records consumption by workspace, a workspace being a subdivision of an organization that separates projects, environments or teams under shared billing. With each product in its own workspace, the Usage and Cost Analytics API reports usage and costs for each one, and it is the recommended tool for ongoing monitoring at that level.

Some of the startup's older scripts still run in the default workspace that every organization has. The Usage and Cost Analytics API reports that traffic under the default workspace's own `wrkspc_` ID, so it shows up like any other workspace. The legacy Usage and Cost API shows `null` for its `workspace_id` instead.